# Briefing for an Engineering Manager: What Turning On Fallback Commits You To

Your team has proposed server-side fallback, in which Claude Platform retries a refused request on a different model. Four points affect the approval.

**It is a beta.** Requests need the header `server-side-fallback-2026-07-01`. It is offered on the Claude API and on Claude Models on Google Cloud (Anthropic managed). The supported models are claude-opus-5, claude-opus-5-5, claude-opus-5-6, claude-sonnet-5-5, claude-sonnet-5-6, claude-fable-5, claude-fable-5-1, claude-fable-5-2, claude-mythos-5-1 and claude-mythos-5-2.

**You can pay for output that you never see.** In a non-streaming call where the first model writes something and then refuses, the response drops that output and the fallback model begins without it. The tokens are still billed and appear in `usage.iterations`, the per-attempt usage list. `content` opens with the `fallback` blocks that mark each handover, followed by the fallback model's content. Requests that enable Resumable Messages keep blocks under different rules.

**Streaming agents still need refusal handling.** A fallback model can call tools just as the requested one can. But if a streamed refusal arrives while a tool-use block is open, whether for a client, server or MCP tool, no retry happens and the block's input may be truncated. The refusal may still carry a token for the team's own retry. A non-streaming request with no schema does get retried at that point.

**Schemas narrow the choice of model.** For requests with structured outputs or strict tool use on a Claude 5.5 or earlier model, `fallbacks: "default"` skips anything later than Claude 5.5, and the refusal can be final. The team can name a later model in `fallbacks`, accepting its rules and a rare `schema_enforcement_failed` stop. Doing so returns a 400 error if the request includes a strict server tool other than code execution.